"Executing queries" is a short section of Anthropic's warehouse skill skeleton, the placeholder version of its main warehouse skill for Claude published on June 3, 2026. It ranks the ways Claude may reach the data warehouse. The first choice is a managed connection, if available, which provides a query tool and a schema tool. The second is a CLI fallback, if installed, with a default project and a fallback project. When neither is present, the instruction is to "ask the user to authenticate, then stop".